An engineer on a warehouse inventory assistant fixes a typo in one tool description partway through a long conversation. The next Claude API request writes the system prompt and the entire message history to the cache again, although neither was touched.

The cause lies in how the Claude prompt cache matches requests. It compares a prefix byte for byte, in a fixed order: tools first, then the system prompt, then messages. Whatever follows the first differing byte is invalidated. Tool definitions sit at the very front, so the one-word fix discarded everything behind them. An edit to the system prompt would likewise invalidate all the messages that follow it.

For the inventory assistant, the working rule is to keep tools, system prompt and earlier messages identical between requests, and to put content that varies at the end of the newest user turn.